When estimating token spend for a coding product on Claude Opus 4.8, count how often the user speaks. The model reasons more after user turns, which is the main reason that sessions with several of them tend to consume more tokens, and its behavior can differ as well. Agents built around multiple user turns are called interactive or synchronous, and agents given a single user turn are called autonomous or asynchronous.